A New England road trip with Wyndham hotels along the route, the best-value Wyndham hotel near a European beach for 100,000 Wyndham Rewards points, and airport hotels near LAX for an early morning flight are all requests a user might put to Claude. So are a comparison of family-friendly Orlando hotels with free breakfast and a pool, and a pet-friendly hotel under $175 per night near Great Smoky Mountains National Park. Each is an example prompt suggested by the Claude marketplace listing for the Wyndham Hotels and Resorts plugin.